The time-alignment reference for the `root-cause-capa` skill in Claude for Manufacturing singles out a one-hour daylight-saving offset as the classic version of timestamp misalignment, the problem in which plant systems recording the same event disagree about when it happened. The reference notes that this offset is invisible for exactly half the year.